# Checklist: Claude Code on a network with its own proxy

Machines behind a company proxy, or with tools installed in unusual locations, call for a particular group of Claude Code settings. Most concern the sandbox, the feature that isolates Bash commands from the filesystem and network on macOS, Linux and WSL2. The checklist is ordered by which files can hold each key.

**Allowed in any settings file (user, project, local or managed)**

- To send the sandbox's HTTP traffic through your own proxy, use `sandbox.network.httpProxyPort`.
- For SOCKS traffic, the matching key is `sandbox.network.socksProxyPort`.
- If Macs sit behind a MITM (man-in-the-middle) proxy, `sandbox.enableWeakerNetworkIsolation` lets `gh`, `gcloud` and `terraform` verify TLS inside the sandbox. It applies to macOS.
- When Anthropic is unreachable from the network, `skipWebFetchPreflight` skips the WebFetch hostname check.

**Allowed in `~/.claude/settings.json` or managed settings only**

- `sandbox.network.tlsTerminate` makes the sandbox proxy terminate TLS, which allows it to read HTTPS requests.
- `sandbox.ripgrep` selects your own ripgrep binary for use within the sandbox.

**Allowed only in managed settings, which your organization deploys**

- `sandbox.socatPath` tells the sandbox proxy where to find a `socat` binary that is outside `PATH`.

The two TLS-related keys solve different problems. `tlsTerminate` changes what the sandbox proxy does with HTTPS, whereas `enableWeakerNetworkIsolation` helps three command-line tools verify TLS behind a MITM proxy. The two binary keys differ in who can set them: a developer can choose ripgrep in user settings, but the `socat` path requires an administrator.